**Once you've built an eval suite, do you leave it frozen? What does Rogo do with its tests over time?**

Rogo keeps changing its eval. The company, which operates an AI platform for investment banks, private equity firms and other financial firms, adds tasks that prove each new capability its product gains, and it retires tasks that every model now passes. Alex Wang, Applied AI at Rogo, summed up the practice: "Treat the eval as a product, not a one-time report." Rogo is not alone in this; trading firm Optiver likewise planned a harder eval after one of its benchmarks neared saturation.